**Q: My Claude Code plugin already has a `hooks/hooks.json`. If I add hooks to `plugin.json` too, does one replace the other? And what can I put in that key?**

Neither replaces the other. When the plugin has a `hooks/hooks.json` file, Claude Code merges it with whatever you declare under the `hooks` key of the manifest, which is the `plugin.json` file in the plugin's `.claude-plugin/` directory.

The `hooks` key takes three forms:

- A path to a `.json` file, such as `"./config/extra-hooks.json"`.
- An inline hooks object, in the same shape as `hooks` in `settings.json`.
- An array that mixes file paths and inline objects.

A file path is relative to the plugin root and has to start with `./`, or validation fails.